A team lead at a media analytics startup, Priya, is planning the next quarter on Google Cloud. The backlog mixes several jobs: designing how data moves from ingestion to reports, reshaping raw tables, producing notebooks for analysts, and tying the steps together so they run in order. She asks whether one add-on for the team's coding agent could cover the whole list.

Data Agent Kit Starter Pack, a plugin in the Claude marketplace, describes skills in four areas that line up with her backlog. The design work matches its skill for architecting complex data pipelines. Reshaping tables falls under transforming data with dbt. For the analysts, it writes Spark notebooks and BigQuery SQL notebooks. Connecting the steps is covered by orchestrating end-to-end workflows across the data ecosystem of GCP, meaning Google Cloud. Her engineers would request each task through natural language prompts.